**Defining a structured output shape in Ruby**

*First time with the Anthropic Ruby SDK. I want Claude to return data in a fixed shape. How do I describe that shape as a Ruby class?*

Write a class that inherits from `Anthropic::BaseModel`, and declare each field with either `required` or `optional`, followed by the field name as a symbol and its type:

```ruby
class FamousNumber < Anthropic::BaseModel
  required :value, Float
  optional :reason, String
end
```

In this model, `value` is a required `Float` and `reason` is an optional `String`. The class serves as the schema for structured outputs on the Claude API: pass it to `client.messages.create` as `output_config: { format: FamousNumber }`. Models can also refer to each other, for example through `Anthropic::ArrayOf[FamousNumber]` in another `Anthropic::BaseModel` class.